**What do I get back from Claude at the end of the survey build step in the Claude Code Migration Kit? I'm trying to plan the rest of my week around this port.**

You get progress numbers and a time estimate. The prompt `prompts/05-survey-build.md` tells Claude to stop and show you the round-over-round error counts, so you can see how the error queue changed with each rebuild. The report then ends with an estimated duration for the next step, Step 5, which is hello world followed by smoke. That estimate comes in two units, wall-clock minutes and active-attention minutes, and Claude is to base it on the rounds it just timed.